**Q: How do I limit how many pages Claude pulls in one turn, and does the limit always hold?**

Set the `max_uses` parameter on the web fetch tool in your Messages API request. It limits the number of fetches in a turn, and it is one of the suggested measures when data exfiltration is a concern.

It does not hold in every case. With Resumable Messages, which are in beta, a turn that you resume with a resumption token can exceed `max_uses`. If your application resumes turns that way, account for the possibility of extra fetches, and consider `allowed_domains` as well to restrict fetches to known safe domains. Managed Agents have web fetch on by default without the `max_uses` option.